**Q: I heard Anthropic doesn't trust its own AI code reviewers straight away either. Is that accurate?**

It is, according to Anthropic's article "The path to an AI-native SDLC". The article says that new AI reviewers at Anthropic start in shadow mode, which means assessing live changes without taking action. People approve a new reviewer's comments until they trust it. For teams using Claude Approvals (beta), which applies team-set rules and risk levels to decide who must approve each change, there is an observe-only mode that serves the same purpose. Shadow mode can also continue after a team's first change ships.